Samir's team is replacing the OAuth credentials for their CRM connector, a remote MCP server listed in the Claude connector directory. He needs Anthropic to have the new values so that users can keep signing in, and he can't find them among the tagline and description fields.

Sign-in settings have their own section. In the developer portal at claude.ai/directory/manage, Samir opens the listing's submission detail page and goes to **Connection & authentication**. There he clicks **Edit authentication** or **Author authentication**. The label varies, and he uses whichever one the section shows. This is the place to change how users sign in to the connector, including the OAuth client ID and secret that Anthropic holds.

He needs the same access that submitting to the directory requires, and the dashboard shows only his own organization's submissions.